**Q: I'm pasting the Rust MCP client tutorial's snippets into one file and I've lost track of the braces. What goes inside the `impl` and what stays out?**

For the Rust client in the Model Context Protocol (MCP) "Build an MCP client" tutorial, `request_model` (calls Claude), `chat_loop` (the terminal prompt) and `cleanup` (stops the session) are methods inside `impl MCPClient`. That block closes right after `cleanup`. The entry point `main` and the tool-conversion function `convert_tools` sit outside it. With bodies omitted:

```rust
impl MCPClient {
    // ...earlier methods...
    async fn request_model(&self, messages: &[Message]) -> Result<Vec<Value>> { /* ... */ }
    async fn chat_loop(&mut self) -> Result<()> { /* ... */ }
    async fn cleanup(&mut self) -> Result<()> { /* ... */ }
}

#[tokio::main]
async fn main() -> Result<()> { /* ... */ }

fn convert_tools(tools: &[McpTool]) -> Vec<ToolDefinition> { /* ... */ }
```

Rust doesn't require a particular order, but the scope must be right. Run `cargo check` to confirm it compiles.